An associate at a private equity firm collects reporting packs from the companies the firm has invested in, along with a stream of notices and confirms. He rekeys the details by hand to see whether they agree with what the firm has on file.

Anthropic's guide "The AI Investment Firm" describes Claude taking on this job in middle-office operations. The sequence has three steps. First, Claude turns notices, confirms and portfolio-company reporting packs into structured terms. Next, it checks those terms against the firm's records. Finally, it flags mismatches for the operations team.

Claude's part, as the guide describes it, ends with the flag, and the mismatches go to the team. The same use case also has Claude comparing broker and administrator statements against internal numbers, with each discrepancy cited by page.